In a legal-research assistant, customers start their own searches, but the vendor also runs nightly re-indexing jobs that it considers its own expense. The developer's first plan was two deployments of the app, one for each payer.

The Linked billing beta that Anthropic launched on November 17, 2026 made the payer a per-request choice. First, the customer linked their Claude organization. After that, the developer set `billing_policy` on each request to `/v1/messages` or `/v1/chat/completions` to choose who pays. The beta header was `user-profiles-billing-2026-10-01`.

A single codebase can therefore handle both cases. The search handler sets `billing_policy` so that the customer's organization pays, and the nightly job sets it so that the vendor pays. Linked billing worked for customers whose organization pays Anthropic directly for API usage.